# Decision guide: does Claude for Excel fit this job?

Claude for Excel is an Excel add-in, generally available on Pro, Max, Team, and Enterprise plans, that answers questions about workbooks, adjusts assumptions, debugs errors, and builds or populates models. Three questions show whether it suits a given piece of work.

## 1. Where will you open the workbook?

| Excel version | Does the add-in run? |
|---|---|
| Excel on the web | Yes |
| Excel on Windows with a Microsoft 365 subscription | Yes, build 16.0.13127.20296 or later |
| Excel on Mac | Yes, version 16.46 or later, build 21011600 or later, on macOS 13.3 or later |
| Excel 2016 or 2019, perpetual or volume license | No |
| Excel on Android | No |
| Excel on iPad | No, because iPad lacks the SharedRuntime support that the add-in requires |

## 2. Which Excel features does the task depend on?

Two capabilities are unsupported: data tables, and macros and VBA operations. A task that consists of either one is outside what the add-in does. Sorting, filtering, editing pivot tables, conditional formatting, and data validation dropdowns are supported, and you can ask for them directly.

## 3. What are the stakes?

Three kinds of work are not recommended unless a specific safeguard is in place.

* **A final client deliverable** needs human review. Claude for Excel is not recommended for it otherwise.
* **An audit-critical calculation** needs verification of the result.
* **A model that contains highly sensitive or regulated data** needs proper controls.

A "no" on the first question means changing to a supported Excel version. An unsupported feature in the second means doing that part without the add-in. A match in the third means arranging the review, verification, or controls before relying on Claude for Excel.